An engineering manager notices that some of her developers run checks during code review and others skip them. Separately, she maintains an open source date-parsing library whose users often call it incorrectly. Claude Code plugins apply to both problems, because Anthropic says they help standardize Claude Code environments around a set of shared best practices. One use case it lists is enforcing standards: engineering leaders keep a team consistent by using plugins to ensure that specific hooks run for code reviews or testing workflows. Hooks customize Claude Code's behavior at key points in its workflow. Another is supporting users: open source maintainers, for example, can provide slash commands, which are custom shortcuts for frequent operations, that help developers use their packages correctly.